**Calling Claude from an AKS pod in Python with an Entra token**

A Python workload on Azure Kubernetes Service (AKS) that authenticates with Microsoft Entra gives the Anthropic SDK a function that returns the Entra access token string, along with the IDs of its federation rule, organization, service account and workspace. Requests such as `client.messages.create(...)` then work as usual. In the scope, `<APP_ID>` is the Claude API audience registration's client ID. The class bundling these inputs is `WorkloadIdentityCredentials`, imported from `anthropic`:

```python
import os
from pathlib import Path

import anthropic
import requests
from anthropic import WorkloadIdentityCredentials


def get_entra_token() -> str:
    assertion = Path(os.environ["AZURE_FEDERATED_TOKEN_FILE"]).read_text()
    resp = requests.post(
        f"https://login.microsoftonline.com/{os.environ['AZURE_TENANT_ID']}/oauth2/v2.0/token",
        data={
            "client_id": os.environ["AZURE_CLIENT_ID"],
            "grant_type": "client_credentials",
            "scope": "api://<APP_ID>/.default",
            "client_assertion_type": "urn:ietf:params:oauth:client-assertion-type:jwt-bearer",
            "client_assertion": assertion,
        },
        timeout=5,
    )
    resp.raise_for_status()
    return resp.json()["access_token"]


client = anthropic.Anthropic(
    credentials=WorkloadIdentityCredentials(
        identity_token_provider=get_entra_token,
        federation_rule_id=os.environ["ANTHROPIC_FEDERATION_RULE_ID"],
        organization_id=os.environ["ANTHROPIC_ORGANIZATION_ID"],
        service_account_id=os.environ["ANTHROPIC_SERVICE_ACCOUNT_ID"],
        workspace_id=os.environ.get("ANTHROPIC_WORKSPACE_ID"),
    ),
)

message = client.messages.create(
    model="claude-opus-5-6",
    max_tokens=1024,
    messages=[{"role": "user", "content": "Hello from Azure"}],
)
print(next(block.text for block in message.content if block.type == "text"))
```